**Q: Some older MCP code I inherited mentions "tasks." What did that feature originally do?**

As SEP-2663 (created 2026-04-27) describes it, the experimental `tasks` feature in the Model Context Protocol (MCP) `2025-11-25` specification was an alternate execution mode. It applied to three kinds of operation: tool calls, elicitation, and sampling. Rather than blocking until a final result was ready, the receiver of a request could return a poll handle, which the other side checked later for the outcome. Be aware that SEP-2663 removes that experimental version from the core protocol and redesigns tasks as an official extension, so your inherited code may follow a superseded design. The current MCP specification and its changelog are the authority on what to implement.